**Route targets in a Claude Enterprise MCP tunnel: OAuth servers only**

Routes, the named entries that tell the tunnel's proxy where to send traffic, have two permitted kinds of target in Claude Enterprise. The first is an MCP server that requires OAuth. The second is that MCP server's authorization server, and only when sign-in needs it. A route to the authorization server is needed for OAuth sign-in through the tunnel in two cases: the authorization server is inside your network, or its source-IP allowlist blocks Anthropic. Point routes at nothing else.